**Q: We've used Terraform for years but just picked up Anthropic's provider. What does the permission policy on a Bedrock agent's memory tools look like when I read it back?**

It is an object with three read-only nested attributes: `always_allow`, `always_ask` and `auto`. In the Anthropic Terraform provider's `anthropic_beta_bedrock_agent` data source, which reads a Managed Agents agent on Amazon Bedrock, `permission_policy` is the permission policy for tool execution. For the memory toolset it appears in two places with the same shape:

```
tools.memory_toolset_20261030.configs.permission_policy
tools.memory_toolset_20261030.default_config.permission_policy
```

The schema lists no fields inside `always_allow`, `always_ask` or `auto` in either location. The provider is in public beta, so breaking changes are possible.